**I just started with the Claude desktop app and I've looked everywhere for a place to add a skill. Do connectors, skills, and plugins each have their own menu somewhere?**

All three are added from the same place. In claude.ai or the Claude desktop app, open **Customize** in the sidebar, which is also reachable at https://claude.ai/customize. Some sidebars show **Plugins** instead of **Customize**; if yours does, use that entry. From there you can add MCP connectors (which give Claude access to a tool or data source), skills (written instructions for how you do a task), and plugins (packages that bundle skills, connectors, commands, and agents into one install).